**Failover in the middle of a lesson**

When its primary route is busy, an online piano theory tutor shifts a live conversation from the Claude API to Amazon Bedrock, sometimes from `claude-opus-5-6` to `claude-haiku-5-5` as well. The developer worries that reasoning saved from earlier turns will confuse the new model or add charges, and considers rewriting it as plain text.

The saved reasoning consists of thinking blocks, the record of work Claude did before answering. They can go to another model or platform and should be sent unchanged. If the receiving model can't read a block, the API drops that block and doesn't bill it. The failover code therefore passes the history along as is, with no editing or conversion. The reasoning isn't guaranteed to survive every switch, since a dropped block takes its reasoning with it.